A pension fund trustee keeps hearing that investment managers use artificial intelligence, and she suspects most of it amounts to demonstrations that never touch money. She wants one named case in which a machine's research ended up in live trading.

The Code with Claude London session "Building signals that trade themselves" offers such a case. Its description states that Man Group, a regulated investment firm, had trading signals in production, running real capital, that were researched, backtested and proposed by AI. Backtesting means checking an idea against historical data. The claim speaks to her doubt because it covers three stages of the work and says the signals were live at the time of writing. It comes from the session description itself. To hear how it was done, she can watch the recording of Tushara Fernando's talk on the session's page at claude.com.